**Files API current format: expiration, pagination, and filtering**

The Files API's current response format applies to Claude API requests sent without the `files-api-2025-04-14` beta header. It supports file expiration: set `expires_in_seconds` when uploading, and file objects report `expires_at`. For listing files, it offers pagination with `page` and `next_page`, plus an `ids[]` filter. These capabilities were announced when the Files API left beta on August 19, 2026.